Cameras, microphones and speakers are represented in the Zoom Video SDK for Linux by `IZoomVideoSDKCameraDevice`, `IZoomVideoSDKMicDevice` and `IZoomVideoSDKSpeakerDevice`, while a virtual background item is an `IVirtualBackgroundItem`. The API reference in the Zoom plugin for Claude groups those four as Devices. Testing an audio device is done with `IZoomVideoSDKTestAudioDeviceHelper`. Settings are split by media type across three helpers: share settings in `IZoomVideoSDKShareSettingHelper`, video settings in `IZoomVideoSDKVideoSettingHelper` and audio settings in `IZoomVideoSDKAudioSettingHelper`.